**Vague prompts and Claude: the short story example**

A vague prompt is one that names a task but gives Claude no guidance on the result. An example is "write a short story about a character who discovers a hidden talent." Claude could take this request in countless directions. The story might run to 200 words or 2,000 words, feature one character or five, and focus on comedy or on drama. The author cannot predict which version will come back.